**Q: When my MCP server is overloaded it drops some webhook events. Setting `throttled: true` covers that, right?**

It does not. In the MCP Events extension (SEP-3415, 2026-10-05), `throttled` and `retryAfterMs` in the `deliveryStatus` object of an `events/subscribe` refresh response describe deliveries that are being delayed. A server whose protective throttling goes further and skips events outright signals that as a gap, and not through these fields. It uses `truncated: true` or a `gap` control envelope POSTed to the callback URL:

```json
{"type":"gap","cursor":"<fresh>"}
```

Both throttling fields are advisory, and servers that do not rate-limit outbound deliveries never send them. Client code should therefore handle their absence and watch the gap signals to learn about skipped events.